A Python developer at a language-learning app has a list of greeting prompts to run through Claude Opus 5.6. Results can arrive later, and she wants one submission rather than a call per prompt.

The Message Batches API does this at half the standard price. In the Python SDK, the method is `client.messages.batches.create`, and two types are imported from separate modules:

```python
import anthropic
from anthropic.types.message_create_params import MessageCreateParamsNonStreaming
from anthropic.types.messages.batch_create_params import Request

client = anthropic.Anthropic()

message_batch = client.messages.batches.create(
    requests=[
        Request(
            custom_id="my-first-request",
            params=MessageCreateParamsNonStreaming(
                model="claude-opus-5-6",
                max_tokens=1024,
                messages=[{"role": "user", "content": "Hello, world"}],
            ),
        ),
    ]
)
print(message_batch)
```

`Request` pairs a unique `custom_id` with a `params` object, and `MessageCreateParamsNonStreaming` holds the usual Messages API parameters. She adds one `Request` to the list for each further prompt, giving each its own `custom_id`.